Hana maintains infrastructure scripts for a streaming company that uses Claude Platform on AWS. She knows the name and region of the bucket she wants to relabel, but she has been searching her notes for a short identifier and cannot find one.

For her case the identifier is the bucket's ARN. The bucket is External Storage, a bucket in the organization's own cloud account to which Anthropic writes inference data. Through Claude Platform on AWS, External Storage whose `provider_config.type` is `aws` uses an ID of this form:

```
arn:<partition>:s3:::<bucket_name>
```

Here `<partition>` is the partition of the bucket's region, so Hana fills it in according to where the bucket lives, and `<bucket_name>` is the bucket's name. That string is the `external_storage_id` she passes to the beta Update External Storage endpoint. In other cases an External Storage ID starts with `estrg_`.